**`CLAUDE_CODE_PROJECT_DIR_NAME` and auto memory in Claude Code**

`CLAUDE_CODE_PROJECT_DIR_NAME`, when set beside `CLAUDE_CONFIG_DIR`, supplies the name Claude Code uses for the `<project>` directory under `<config dir>/projects/`. Normally `<project>` is derived from the git repository, but this name applies whichever repository you launch in. Projects launched with that config directory therefore share a single directory for auto memory, the notes Claude writes for itself across sessions. The behavior requires Claude Code v2.1.234 or later.